The prior-auth-review-skill in Anthropic's anthropics/healthcare repository tells Claude what to do when an MCP or WebFetch lookup has an issue: explain what went wrong and what happens next. Its example concerns the NPI connector, which verifies healthcare providers: "NPI verification failed - Provider NPI not found in database. This will result in automatic DENY per policy." The skill's README separately says that recommendations are drafts needing human review and that default mode never recommends DENY.